To make the Claude Cowork home screen carry the organization's own branding, an owner goes to **Organization settings**. The feature is called company branding, and owners on both Team plans and Enterprise plans can add it in organizations where Chat and Cowork appear to members as two separate options.